**Decision Guide: Inductive Bio's MCP Server or Its Full Model Suite?**

Inductive Bio makes prediction models for ADMET, meaning absorption, distribution, metabolism, excretion, and toxicity. Its Claude marketplace listing describes two routes to those models, and the right route depends on which property you need.

**If you need LogD or pKa, use the MCP server.** The MCP (Model Context Protocol) server for Claude gives access to Inductive Bio's models for two physicochemical properties. LogD is lipophilicity, and pKa is acid/base ionization. The listing calls them "key drivers of solubility and permeability." The server provides two tools:

- `list_available_models`
- `predict_properties`

**If you need other assays, contact Inductive Bio.** The company says its full suite spans all tiers of ADMET assays. The examples it names are microsomal stability, efflux, CYP inhibition, brain penetration, and hERG inhibition, "and more." The way to get access is to reach out at https://www.inductive.bio/book-a-demo.

**If fit to your own chemistry matters, note the company's claim.** In describing the full suite, Inductive Bio states that models are fine-tuned to each customer's chemical space to advance predictive performance.

**Two sample cases**

A scientist who wants to know how lipophilic a candidate is, and how it ionizes, is asking about LogD and pKa, so the MCP server covers the question. A second scientist who wants a hERG inhibition prediction is asking about an assay in the full suite, so the next step is the demo booking page.